# Questions about the setup service in a Claude Enterprise MCP tunnel

**What is the `setup` service?** It is one of three services in the reference Docker Compose file for a Claude Enterprise MCP tunnel, alongside `mcp-proxy` and `tunnel-client`. The setup component can create a certificate authority (CA) and the proxy's server certificate, then add the CA to the tunnel with an Owner's setup token through the tunnel certificate API, which is in beta.

**Which image does it use?** It runs the image named in `PROXY_IMAGE`, the same one as the proxy, with the entrypoint changed to `/setup`. If you copied the release into a private registry, that variable and `TUNNEL_CLIENT_IMAGE` both take the addresses of your copies.

**What command does it run?** The service is in the `setup` profile and passes these arguments:

```text
init --api-url=https://api.anthropic.com --output=dir:/data --transport=relay --tunnel-id=${TUNNEL_ID:?} --tunnel-domain=${TUNNEL_DOMAIN:?} --skip-token --register-ca
```

**Where does its output go?** The output location is `/data`, which the mount `./data:/data` maps to the host's `data` directory. Create that directory with the owner that the containers run as, `65532:65532`:

```bash
sudo install -d -m 0700 -o 65532 -g 65532 data
```

**Which ID and domain does it receive?** `TUNNEL_ID` and `TUNNEL_DOMAIN` come from `.env`. When you make another install of a tunnel that already exists, keep that tunnel's ID and domain.

**Will it catch a mistyped domain?** It will not, because the setup component cannot tell that a domain is wrong. An Owner (Owner or Primary Owner in claude.ai) should compare the ID and domain in `.env` with the tunnel's page. Helm users have the same comparison made against `values.yaml`.